**Invalid schema on the Claude Code command line**

A schema handed to Claude Code on the command line has to be valid JSON Schema, and an invalid one is reported as an error. The message that appears in that case is `Error: --json-schema is not a valid JSON Schema`. It belongs to Claude Code's command-line errors, and the thing to inspect and correct is the value passed to the `--json-schema` flag.